**Non-streaming turns go back unchanged**

In a non-streaming response, and in a stream refused before any output, the handover markers come ahead of the answer, so nothing needs trimming before the next turn. Trimming comes up only when a model declines midway through a stream, having already sent blocks. Even then the application retains all `text` and everything that came after the final marker. That marker is the `fallback` block of server-side fallback, a beta feature of the Claude API.